**Q: While working in Claude Code I want to talk through prompt caching for my commerce agent. Which slash command in the Claude for commerce plugin covers that?**

That topic comes from a skill, so you don't need a slash command. Alongside its four commands, the Claude Code plugin for the Claude for commerce blueprint carries six skills, on these subjects:

- the architecture
- prompt caching
- UI as tools
- trust and safety
- evals
- merchant operations

Each skill loads whenever a Claude Code conversation matches it, so a discussion of caching for your agent is the kind of conversation that brings in the prompt caching skill. These six belong to the plugin. They are separate from the five skills that the shopping agent has and the five that the merchant agent has.